**Since Configure is memory that I own, it's fine to keep my passwords and card numbers in it, yes?**

No. The Configure Memory listing in the Claude marketplace does describe Configure as "Portable memory you own," but it also warns users to keep certain things out of their Configure profile. The listing names passwords, payment and health details, government IDs, and other people's private information. Passwords are named outright, and card numbers fall under payment details. The warning is about what the profile holds, so it is worth keeping in mind when you tell Claude to remember something, since Claude saves those facts to the profile. You can see, edit or delete anything already there at configure.dev.